**Q: Our organization configures Claude Desktop through the Admin Console. Which of the built-in browser keys for site policy, cookies, sign-in codes, and certificates work with it?**

They fall into two groups for Claude Desktop on 3P (third-party deployments).

Three site-policy keys are set automatically with the Admin Console: `builtinBrowserDefaultDomainPolicy` (whether Claude may open sites by default), `builtinBrowserAllowedDomains` (sites Claude may use under the `block` policy), and `builtinBrowserBlockedDomains` (sites Claude may not use).

Three others are not available in the Admin Console: `builtinBrowserDataImportEnabled` (importing cookies from another browser), `builtinBrowserSignInCodesEnabled` (Claude finding one-time sign-in codes in connected apps), and `builtinBrowserClientCertificateHosts` (sites that receive a client certificate from the device's store). The last of these can be set only by machine-wide device management.